No SDK pointer is dereferenced unchecked in the listener from the Zoom plugin's captions example for the Windows Meeting SDK. Two patterns appear. A null `messageInfo` ends the handler immediately with `if (!messageInfo) return;`. For `ccMsg`, the message content, `spokenLanguage` and `transcriptLanguage`, the work sits inside a test of the pointer, as with the content below. These guards run through the methods of `ClosedCaptionControllerEventListener`.

```cpp
const zchar_t* content = messageInfo->GetMessageContent();
if (content) {
    std::wstring wstr(content);
    std::string utf8 = wstringToUtf8(wstr);
}
```